Up to 1,000 buckets fit in a single response when you list the Amazon S3 buckets your organization uses as its own storage in the Enterprise Frontier Safeguards beta, but only if you pass `?limit=`. Without that parameter the page size is 20. Either way the order runs from newest to oldest, and anything beyond the current page is reached by putting the response's `next_page` value in `?page=`. The Admin API request that does this listing is `GET /v1/organizations/external_storage`.